**Q: Am I right that `/domino-experiment-setup` in Claude's Domino Data Lab plugin is the command for tracing an LLM agent?**

No, that command serves traditional ML. In the Domino Data Lab plugin from the Claude marketplace, it sets up MLflow experiment tracking:

```
/domino-experiment-setup
```

Running it configures unique experiment names and auto-logging. GenAI tracing for an agent or LLM application belongs to a separate command in the same plugin, `/domino-trace-setup`. The split follows the type of workload: `/domino-experiment-setup` is for MLflow tracking of traditional machine learning experiments, and `/domino-trace-setup` is for tracing agents and LLM applications.